**I'm a researcher, fairly new to coding with AI, and I keep wondering whether my field knowledge still counts for much. My understanding is that the BioKEA talk at Code with Claude says it does. Have I got that right?**

Yes. The Code with Claude session on BioKEA argues that when generation is cheap, taste and domain judgment become the real leverage. Its title makes the same point: "Claude can code, experts still matter: building BioKEA's biodiversity stack." The argument comes out of a specific case, in which a scientist-founder built BioKEA's full biodiversity discovery stack with Claude as the primary coding partner. Besides making that case for expertise, the session covers the patterns that worked while building with Claude. The claim about taste and judgment is the session's own argument, as stated in its description.